`/dialer/call-lists/{callListId}/prospects` is a Prospect Management path in the Zoom Auto Dialer API that carries three operations, as inventoried in the Zoom plugin for Claude:

```
GET   /dialer/call-lists/{callListId}/prospects
POST  /dialer/call-lists/{callListId}/prospects
PATCH /dialer/call-lists/{callListId}/prospects
```

GET lists all prospects in a call list (`ListAllProspectsInCallList`). POST creates one prospect (`CreateProspect`). PATCH updates prospects in batch (`UpdateProspects`).